**data/... paths in Clinical Trial Forecast prompts**

A path written `data/...` in a prompt of the Clinical Trial Forecast skill (anthropics/life-sciences repository) means the same path in the project folder, without `data/`. This is one of the places where a prompt's file layout differs from the layout of an actual run. The general rule is that paths in the prompts are relative to the project folder. A helper agent finds the full path of that folder in its brief for the step.